The `cache_control` field turns on prompt caching in the Claude Messages API, and its position decides the mode. Set once at the top level of the request, it gives automatic caching: the cache breakpoint, the point where the cached prefix ends, goes on the last cacheable block and advances as the conversation grows. Placed directly on individual content blocks, it creates explicit cache breakpoints. Automatic caching is the better fit for multi-turn conversations with a growing message history, and explicit breakpoints are for fine-grained control over exactly what gets cached.